Against Claude Sonnet 4.6, Claude Sonnet 5 is the heavier token user and still the cheaper model to run, according to Anthropic's upgrade measurements on a 478-problem subset of the SWE-bench Pro coding benchmark. Both models ran at their shipped defaults. Sonnet 5 spent more tokens on each task, but its per-token price on the Claude Platform is lower, and the lower price more than covered the added tokens.